**Webhook receiver (Events) in MCP Inspector Client Settings**

**Webhook receiver (Events)** is a field in the Client Settings of the MCP Inspector web client. It holds the public address of the Inspector's webhook receiver. The field differs from its neighbors in how long it lasts. The other client settings are saved, either to `client.json` or, for the enterprise identity provider's client secret, to the secret store. This address is not saved anywhere and holds only for the life of the process.